**Timeline: from TypeScript files to a running MCP server**

This sequence combines the package.json template and the complete example from the mcp-builder skill's Node/TypeScript guide in Anthropic's anthropics/skills repository. The guide covers v1 of `@modelcontextprotocol/sdk`, the Model Context Protocol (MCP) SDK, for projects already using v1.

**Development.** The package, named `{service}-mcp-server`, declares `"type": "module"` and needs Node `>=18`. Its `dev` script runs `tsx watch src/index.ts`.

**Build.** The `clean` script runs `rm -rf dist`, and `build` runs `tsc`.

**Launch.** The `start` script runs `node dist/index.js`, the same file named in `main`.

**Transport choice.** The program reads the `TRANSPORT` environment variable, falls back to `stdio`, and runs streamable HTTP when the value is `http`:

```typescript
const transport = process.env.TRANSPORT || 'stdio';
```

**Key check.** Whichever startup function runs, it first looks for `EXAMPLE_API_KEY`. A missing key ends the process with `process.exit(1)`.

**Connection, local path.** The stdio function creates a `StdioServerTransport`, awaits `server.connect(transport)`, and logs "MCP server running via stdio" through `console.error`.

**Connection, remote path.** The HTTP function sets up Express with `express.json()`, defines a POST `/mcp` route, and listens on the port given by `PORT`, or 3000 when it is unset:

```typescript
const port = parseInt(process.env.PORT || '3000');
```

**Each remote request.** A fresh `StreamableHTTPServerTransport` is built with `sessionIdGenerator: undefined` and `enableJsonResponse: true`. The handler registers `res.on('close', () => transport.close())`, awaits `server.connect(transport)`, and finally awaits `transport.handleRequest(req, res, req.body)`.